The Claude API is the default destination for model calls from a self-hosted Claude Managed Agents server, which is the Managed Agents service running on your own infrastructure. Unless you configure a different inference provider, each call takes the conversation so far to the Claude API. Three identifiers go along with it: the ID of the session, the ID of that session's agent, and the ID of that session's environment.